Tools sometimes fail to show up as expected after a Model Context Protocol (MCP) server has been set up for Claude Code, which acts as the MCP client. Such servers are configured in a checked-in `.mcp.json` file, in global configuration or in project settings. For diagnosing the connection problem, Anthropic's CLAUDE.md guide of November 25, 2025 points to the `--mcp-debug` flag.